`last_activity_date` is an optional field on each row of the Claude API's List User Activity response (`GET /v1/organizations/analytics/users`), available to Claude Enterprise organizations using an API key with the `read:analytics` scope. Its value is a UTC day in YYYY-MM-DD format: the most recent day inside the requested window on which the user had any counted activity. The response leaves the field out for as long as last-activity reporting is not enabled for the organization.